The Zoom Chatbot API sends messages under a bot's identity, and the Zoom plugin's Team Chat skill lists six key features for it. Rich message cards hold headers, images, fields, buttons and forms. Custom `/commands` trigger webhooks. Button actions are interactive buttons with webhook callbacks. Form submissions collect user input. Dropdown selects offer channel, member and date/time pickers. LLM integration connects the bot with models such as Claude or GPT.